**PHP developer here. After a Claude user profile enforcement webhook, which ID do I look up, and what if the lookup 404s?**

Look up `data.id`, the profile's ID. The event holds IDs instead of the profile or the enforcement action (the restriction or ban), so pass that value to `GET /v1/user_profiles/{id}` to see what changed. The SDK methods include:

- PHP: `$client->userProfiles->retrieve()`
- Java: `client.userProfiles().retrieve()`
- C#: `client.UserProfiles.Retrieve()`
- Rust: `client.user_profiles().retrieve()`
- Python and Ruby: `client.user_profiles.retrieve()`

A `404` from this call means the profile was deleted.

These events are part of organization webhooks, in beta on the Claude API (header `webhooks-2026-10-07`). Their delivery isn't live, so Anthropic doesn't send them.